**Checking a model ID before adding takeover of refused turns**

Before building logic that lets a second model take over a refused Claude API turn, compare the application's model ID with the supported set. The only supported Haiku model is `claude-haiku-5-5`. Sonnet support covers `claude-sonnet-5`, `claude-sonnet-5-5` and `claude-sonnet-5-6`. For Opus, the IDs are `claude-opus-4-8`, `claude-opus-5`, `claude-opus-5-5` and `claude-opus-5-6`. The remaining six are `claude-fable-5`, `claude-fable-5-1`, `claude-fable-5-2`, `claude-mythos-5`, `claude-mythos-5-1` and `claude-mythos-5-2`. The feature is the Resumable Messages beta, used with the header `resumption-2026-10-08`.